The error response from a Claude Enterprise Analytics API engagement or adoption endpoint doubles as a freshness check. Requesting a date that is not yet available returns a 400 error that names the most recent available day. Reading it is more reliable than assuming a fixed time, because freshness varies by query and upstream data pipelines can run late. Data missing well past the typical 1-day lag usually indicates a pipeline failure on Anthropic's side; contact support if the gap persists.